**A written rule versus a blocked edit**

Kwame's local setup breaks whenever the `.env` file changes, so he added "never edit `.env`" to his project's CLAUDE.md, the instruction file that Claude Code loads every session. He wonders whether repeating the line in a skill, or writing it in capitals, would make it airtight.

It would not. In Claude Code, an instruction in CLAUDE.md or in a skill is a request and carries no guarantee, because Claude reads it as a prompt instruction. Enforcement comes from a hook, an action that Claude Code runs at a lifecycle event without Claude deciding to run it. A `PreToolUse` hook that blocks the edit to `.env` is what actually stops the change.

Kwame can sort his other rules the same way: any rule that must hold every time should be a hook rather than a prompt instruction.